**Started Claude Code with `--settings` and checked `/status`. Nothing is labeled "--settings". Did it ignore my flag?**

Look for a different label. On the `Setting sources` line of the **Status** tab, which lists the settings sources in use, Claude Code shows anything passed with the `--settings` flag as `Command line arguments`. Suppose you launch a session like this:

```bash
claude --settings '{"model": "claude-opus-5-5"}'
```

Running `/status` in that session lists the inline JSON under the name `Command line arguments`.

The same line also tells you about managed settings, the ones your organization deploys. When they are in effect, their entry has a note in parentheses saying how they reached your machine.